**Q: Our team splits tickets across a couple of help desks. Is there a Claude plugin that handles support queues, and which tools does it cover?**

Yes, the Claude marketplace lists a plugin called Zapier for Customer Support, at claude.com/marketplace/plugins/zapier-for-customer-support. Its purpose is working the support queue, and the listing names five support tools: Zendesk, Freshdesk, Help Scout, Intercom and Front. If your tickets live in any of those five, they fall within what the listing covers. As the name suggests, the plugin reaches those tools through Zapier, so Zapier is the connection between Claude and your queue.